After a person speaks to Claude, what remains in chat history is text, and the person's existing privacy settings govern it like any other chat, including a decision not to share chats to improve Claude. The audio is discarded once it has been converted. This is the default handling for Claude voice mode conversations and dictated prompts, and Anthropic keeps audio only when the person opts in to sharing voice recordings.